An ultrareview run (`/code-review ultra` in Claude Code, a research preview) is counted at the moment its cloud session starts. From then on, the consequence of an unfinished review depends on how it is paid for. If the review is one of the account's free runs, stopping it early or having it fail to complete still consumes that free run. If it is a paid review, billing covers only the portion that actually ran.